**Q: I've been using Claude for a while and I'd like to read up on how Anthropic approaches privacy. Is there one place I should go for that, or do I need to dig through help articles?**

Go to Anthropic's Privacy Center. That is where Anthropic, the company that makes Claude, sends people who want more information about its privacy practices. The Claude Help Center has a short article on exactly this question, titled "Where can I learn more about Anthropic's Privacy practices?", and its answer is a referral to the Privacy Center. That article doesn't lay out the practices itself, so reading it won't give you the details. For the fuller account of how Anthropic handles privacy, start with the Privacy Center.